An integration that copies Security posture activities from the Compliance API Activity Feed into a SIEM (security information and event management system) keeps a list of activity `id` values for deduplication. An entry may be dropped from that list only when it was stored over 16 days ahead of a reference point. To have that point, note when each completed daily 15-day re-read began, and use the latest recorded start.